The prototype of a meal-planning chat app was built on the first-party Claude API, using a beta feature for its ongoing conversations and a server-side backup in the same requests. Management now asks whether it can launch on Google Cloud Vertex AI or Microsoft Foundry instead.

The beta in question is message threads, enabled with `message-threads-2026-08-12`. Message threads are in beta on the Claude API, Claude Platform on AWS and Foundry. They are not supported on Vertex AI or Amazon Bedrock, so a Vertex AI launch would need a different approach to conversations.

Foundry keeps the threads but not the guarantee about the backup. Server-side `fallbacks` combined with a thread are documented for the Claude API only. An app that relies on both together should stay on the Claude API, while one that needs threads alone can also choose Claude Platform on AWS or Foundry.